**Confident or uncertain? Similar documents compared**

In Anthropic's claude-for-legal litigation-legal plugin, the privilege-log-review skill separates entries that are confidently privileged (✅, no flag) from entries that are uncertain (✅ + ⚠️, designation kept and flagged for the attorney). Documents of the same general kind can land on either side.

| Topic | Confidently privileged (✅) | Uncertain (✅ + ⚠️) |
|---|---|---|
| Who is on the communication | Client and outside counsel seek or give legal advice, and no third party is copied | A third party is present, who may share a common interest, be an agent, or cause waiver |
| In-house counsel | The advice is clearly legal, not business, with no third parties | Counsel does both legal and business work, so dominant purpose is the attorney's call |
| Work product | It was created in anticipation of litigation, by or for counsel | It predates litigation, and "reasonable contemplation of litigation" is fact-specific |
| Content | Control-group members communicate about legal strategy | The document is part legal and part business, and may be redacted in part, withheld in full or produced |

One further uncertain case has no counterpart in the ✅ column: waiver risk, where the history of later sharing is ambiguous.

The in-house row also depends on geography. If the jurisdiction is non-US or the matter touches EU regulators, the skill allows no ✅ for in-house communications and sends all of them to attorney review with a jurisdiction note.

Open points on either side are labeled with three markers. `[UNCERTAIN]` is for close privilege calls, waiver scope and doctrine questions. `[VERIFY]` is for a factual assertion about a document, custodian or date. `[CITE NEEDED]` shows that a call still lacks a supporting rule, local variant or authority.